`anthropic-version`, `anthropic-beta` and `anthropic-workspace-id` are the three headers listed for Archive a Credential, the beta Claude API endpoint at `POST /v1/vaults/{vault_id}/credentials/{credential_id}/archive`. All three are marked optional. `anthropic-version` is a string, `anthropic-beta` is an array of `AnthropicBeta` values, and `anthropic-workspace-id` is a string. The endpoint archives a credential stored in a vault.